Ingrid leads a monorepo team and wrote separate review guidance for the `frontend` and `billing` folders. The automated reviewer seems to follow the top-level rules but not the folder-specific ones.

Her team uses Code Review, Claude Code's reviewer for GitHub pull requests, which takes a repository's review instructions from `REVIEW.md` files at the root and in subdirectories. The **Claude Code Review** check run on her pull request carries this message: "This review applied the repository's review instructions (REVIEW.md) from its default branch, which is not protected against direct pushes."

That wording means the review read the root `REVIEW.md` only, taken from the default branch. Her subdirectory files weren't read on this review, which accounts for the missing folder rules. The condition the message names is that the default branch has no protection against direct pushes.